**Q: We've stopped taking one type of matter altogether. Can I get the litigation-legal customize skill to wipe it from my profile?**

It is instructed not to delete it. The `/litigation-legal:customize` skill in Anthropic's claude-for-legal repository has a guardrail that reads "Never delete a section." If you ask to remove a matter type from scope, the skill tells Claude to offer to mark it instead:

```
[Not currently handled]
```

Claude is also told to explain what changes in intake routing as a result, so you know how new matters of that type will be treated. The section stays in your practice profile with the marker on it.